**`vault_not_found_error` on the last run, deployment now paused. Steps to recover?**

Repair the reference first, then unpause. In Claude Managed Agents (beta), a scheduled deployment that hits an unrecoverable session-creation error records a failed run and pauses itself. A missing vault (`vault_not_found_error`) does this, and so do an archived vault (`vault_archived_error`) and an archived environment (`environment_archived_error`).

You have two ways to repair it: fix the resource that the deployment references, or update the deployment so it uses a different one. Then resume the schedule, here with the Python SDK:

```python
client.beta.deployments.unpause(deployment.id)
```

The deployment picks up at its next scheduled occurrence. Triggers missed during the pause are not backfilled.